# Reaching Claude through a gateway behind company sign-in

An internal wiki assistant at a manufacturing firm is written in Rust and must reach Claude through a gateway that accepts only tokens from the company's sign-in system. The developer wrote a background timer that fetches a fresh token and rebuilds the client, yet requests still fail with 401 when the timing slips.

The Anthropic Rust SDK (beta) handles this through the `credentials()` method on `ClientBuilder`. Pass it an async function that fetches an access token. The client caches the token, refreshes it before it expires, and also refreshes it after a 401 response, so the timer can be deleted.

```rust
let client = ClientBuilder::from_env()
    .base_url("https://gateway.example.com")
    .credentials(async move || {
        let request = oauth.exchange_client_credentials();
        let token = request.request_async(&http).await?;
        anyhow::Ok(AccessToken::new(token.access_token().secret()))
    })
    .build()?;
```

Here `oauth` is a `BasicClient` from the `oauth2` crate, and `http` is the `reqwest` client that sends the token request.